Calls to Noor's HTTP MCP server began failing some time after she signed in. She suspects an expired token or a missing scope, and her habit is to decode tokens by hand.

The Auth tab (key `a`) of the MCP Inspector TUI, the Inspector's terminal interface, shows this for HTTP and SSE servers. It displays the access token's decoded claims: issuer, audience, subject, scopes, issued-at, and expiry relative to now. The signature isn't verified, so the display is not proof that the token is valid. For an opaque token, which has no claims to decode, the tab shows the `scope` and `expires_in` values from the token response instead.

These are the same OAuth fields as in the web client's Connection Info. If Noor opens the tab before any authorization has happened, it says there is no OAuth information yet.